A QA engineer named Mei watches Claude Code run a build command on a freshly managed laptop without asking her first. She had assumed every shell command would show a prompt, and she asks her administrator why it didn't.

The cause is a default. In Claude Code, sandboxed Bash commands run without a prompt while `sandbox.autoAllowBashIfSandboxed` is at its default of `true`, apart from the exceptions documented for auto-allow mode. For those commands the sandbox is the control, not a person's approval. The HIPAA settings example README in the anthropics/claude-code repository, which describes the example `settings-hipaa.json` the laptop was built from, says to set `sandbox.autoAllowBashIfSandboxed` to `false` if the organization's policy requires a person to approve each command. Whether to change it is the administrator's decision, based on what that policy says.